`environment_id` is how a Claude Managed Agents session refers to its environment, and the reference looks identical for cloud and self-hosted types: `environment_id=env_...`. To get an ID for a self-hosted environment, one where tools run on your infrastructure, create it through the beta namespace of the Anthropic Python SDK:

```python
client = anthropic.Anthropic()

environment = client.beta.environments.create(
    name="self-hosted", config={"type": "self_hosted"}
)
```

The resulting environment has an ID of the form `env_...`, which sessions then use just as they would use a cloud environment's ID.